**Q: I want to override one tracing setting in code on my Anthropic Java client, but everything else comes from the environment and I don't want to lose it. How do I change just the one thing?**

Begin with `OpenTelemetryOptions.fromEnv()`, which lets you keep the OpenTelemetry options that `fromEnv()` read. Call `toBuilder()` on the result, change what you need, and hand the built object to the client builder's `.openTelemetry(...)` method:

```java
var envOptions = OpenTelemetryOptions.fromEnv();
var client = AnthropicOkHttpClient.builder()
    .fromEnv()
    .openTelemetry(envOptions.toBuilder()
        .tracerProvider(tracerProvider)
        .build())
    .build();
```

This example overrides the tracer provider with one you built yourself. Nested trace settings follow the same approach: use `envOptions.traces().toBuilder()`, make the change, and pass the built result to `.traces(...)`.